The finance director of a consultancy is winding the business down next year and wants to end its Claude subscription. The firm is on a self-serve Claude Enterprise plan, and he fears that cancelling today would cut off staff in the middle of client work.

Staff will keep working. On a self-serve Enterprise plan, cancellation takes effect when the current annual billing cycle ends, and the organization has access up to that point. The action is found in Organization settings > Billing, and an Owner or Primary Owner can carry it out. To see whether he holds one of those roles, the director clicks his name or initials in the lower left corner, where the role appears next to the plan type. Sales-assisted Enterprise plans follow a different route, through the Anthropic Contact or Sales team.